Multi-entity financial modeling, high-precision compliance workflows and deep legal research over large document sets are examples of the harder problems on the Athena Intelligence platform. When Anthropic's case study on the company was written, work of that kind went to Claude Opus 4.6. Most of Athena's autonomous workflows, by contrast, were handled by Claude Sonnet 4.5.